`/ai-governance-legal:policy-monitor` is the drift sweep of the ai-governance-legal plugin in the anthropics/claude-for-legal repository. It looks across three kinds of saved work: AI impact assessments (AIAs), triage results and vendor reviews. From these it finds where the written AI governance policy no longer matches what the team does in practice, and it proposes updates.

```
/ai-governance-legal:policy-monitor
```